Streaming a reply token by token, handling tool activity, handling interrupts and capping how long a turn may run are all needed when a Claude Managed Agents session is connected to AG-UI. So is a mapping between conversations, and here each managed session corresponds to a single AG-UI thread. For the CopilotKit finance assistant quickstart in `anthropics/claude-quickstarts`, all of this work is done by the upstream package `@ag-ui/claude-managed-agents`.